Making video files smaller on a Windows PC, whether one file or every video in a folder, is something an AI agent can do through a plugin in the Claude marketplace on claude.com. The work is done with H.265/AV1 and GPU encoding, and it happens locally, on the files the user already has on the computer. That plugin is called VideoRecompress Studio, after the Windows program it drives.